**Is the project tags beta header something I send once to enroll our Claude Enterprise org, like on the first call?**

It goes on every call. Each request to the project tag endpoints of the Admin API must include this value in the beta header:

```
ce-project-tags-2026-10-09
```

Who adds it depends on how you call the API. If you build the HTTP requests yourself, you set the header on each one. If you use an SDK or the `ant` CLI, the tool sends it for you, but you need the latest version of that SDK or CLI. Project tags are the labels, such as `cost_code` set to `CC-4410`, that Claude Enterprise reports use to group usage and cost.